**The Legal research use case on Claude Academy**

"Legal research" is a Claude Academy use case in the Legal category, built around Claude Cowork. It walks through producing a structured research memo with citations, the kind of document a legal reader can work from, instead of a list of links. Claude Academy lists it at about 10 minutes. The steps cover an optional plugin, connectors, a working folder and a ready-to-copy prompt.